**I assumed a streamed Claude response would be bare JSON objects, one per line. Why do half the lines start with `event:`?**

Claude Messages API streams use server-sent events (SSE), and each event has two parts: a named event type and its JSON data. The type goes on an `event:` line, and the JSON goes on the `data:` line after it. Two consecutive events look like this:

```sse
event: content_block_stop
data: {"type": "content_block_stop", "index": 0}

event: message_stop
data: {"type": "message_stop"}
```

The JSON to parse is the part after `data:`. In both events shown, the object's `type` field repeats the name from the `event:` line.